**Questions and answers on the BillingMart plugin for Claude**

*What is BillingMart in the Claude marketplace?*
It is a plugin, presented as the BillingMart.com MCP Server. An MCP server offers Claude a collection of named tools, and this one is described as covering invoice drafts, estimates, client lookup, expenses and billing reports.

*How does a user connect, and how far does the connection reach?*
Users authorize the server through OAuth, an authorization standard, with scoped permissions. BillingMart's listing says that each tool operates within the connected user's existing access rights, so a tool can reach only what that user can already reach.

*Which tools relate to reporting?*
The tool list includes `ar_ageing_report` and `ap_ageing_report`, where AR and AP are the usual abbreviations for accounts receivable and accounts payable. It also includes `cash_forecast`, `collections_insights` and `accounting_export`.

*Are there tools with status or schedule in their names?*
Two names end in "status": `billing_status` and `ai_credits_status`. A third tool is called `automation_upcoming`.

*What other tools appear beyond invoicing, clients and reports?*
The listing shows `charge_saved_method` and `activate_live_gateway`, as well as `create_api_key` and `cancel_workspace_deletion`.

*Does a reporting tool follow different access rules from a tool such as `create_api_key`?*
No such distinction is drawn. The listing applies its access rule to each tool, so `cash_forecast` and `create_api_key` are both limited by the rights of the user who connected.